**I have two IDs from an RBAC members response and mixed them up. Which is the group and which is the user?**

The prefixes tell them apart. In Anthropic's example response for the Claude API's List RBAC Group Members endpoint, the group ID starts with `rbac_group_` and the user ID starts with `user_`:

```json
"rbac_group_id": "rbac_group_012rppKaSVsmTo6NqRDXQXNF",
"user_id": "user_01WxYzAbCdEfGhJkMnPqRsTu"
```

The `rbac_group_id` value identifies the RBAC Group, and that kind of ID is what belongs in the path `/v1/organizations/rbac_groups/{rbac_group_id}/members`. The `user_id` value sits on each member entry in `data`. These prefixes are the ones shown in the sample values. The RBAC Groups API is restricted to Claude Enterprise organizations.